A deputy general counsel sees a law-firm alert in the morning digest announcing what sounds like a major final rule. It is not ranked in the top category, and she asks why.

The ranking follows an instruction in the `reg-feed-watcher` skill, part of the regulatory-legal plugin in anthropics/claude-for-legal. The skill sorts items into materiality tiers, and a final rule is usually "always material". A law-firm alert, however, is a secondary source: it reports on regulatory action but is not the regulator's own publication.

Claude is told not to classify a secondary-source item as "Always material" on its own strength, and to bump it down a tier until the primary source is located. The item's "Trace to primary" note tells her where to look, with a link to the regulator's site if known.